**Q: I already have a 0.0.x build of OpenShell installed. I'm guessing that's too old for the Claude Managed Agents quickstart?**

Correct. The NVIDIA OpenShell quickstart in anthropics/claude-quickstarts needs a `0.1.x` release. A `0.0.x` release has a different CLI and will not work. Run `openshell --version` first, and skip the install if it already prints `0.1.x`. Otherwise, this is the quickstart's install command:

```sh
curl -LsSf https://raw.githubusercontent.com/NVIDIA/OpenShell/v0.1.2/install.sh | OPENSHELL_VERSION=v0.1.2 sh
```

Afterwards `openshell --version` should print `openshell 0.1.2`. Be aware that the installer adds a system package and starts a service, which is why the quickstart's `openshell-sandbox` skill tells Claude to ask you before installing.